**Checklist: diagnosing skills, plugins and instructions in Claude Code 2.1.283**

When a customized Claude Code installation behaves unexpectedly, these checks use features as they stood in version 2.1.283 (September 25, 2026).

**1. Audit the instructions.**

```
/doctor prompt-audit
```

This command, added in 2.1.283 and also available as `/checkup prompt-audit`, audits CLAUDE.md files, skills, agents and commands for prompting patterns written for older models. The same release improved `prompt-audit` on Claude Code configuration: its report led with stale paths, stale commands and instruction files that contradict each other, and it kept the thinking keywords that Claude Code documents.

**2. Look for a rebuilt plugin record.**

```
claude plugin list
```

If `installed_plugins.json` could not be read at all, 2.1.283 preserved its contents in a neighboring file before rebuilding it. The command above named that file.

**3. Check for reserved names.** Version 2.1.282 (September 24, 2026) reserved `anthropic-skills` and `claude-ai`. Skill folders, command files and workflow commands in those namespaces stopped loading. The allow rules `Skill(anthropic-skills:*)` and `Skill(claude-ai:*)` covered only skills synced from claude.ai. MCP servers configured under either name kept their tools but listed no skills or prompts until renamed. A day later, 2.1.283 reverted the `claude-ai` half: items with that name loaded again, and `Skill(claude-ai:*)` rules became ordinary prefix rules. A missing local skill in the `anthropic-skills` namespace was not helped by that reversal.

**4. Inspect MCP tools.** The `/mcp` tool list in 2.1.283 flagged tools blocked by the organization with a warning icon. It also displayed more tools at a time and responded to the page keys and the mouse.